The time of day, a file seeded in advance or the state of the host repository should never decide whether a Claude agent passes an eval gate. When one of them can, the verdict reflects the environment. A grader that looks at something other than the agent's real output artifact misses the agent as well. The `/claude-api hillclimb` workflow spot-checks gating graders for both faults before its first round, and it describes the first fault as a grader escaping its fixture.